**Can I mark a Safety Case as `undetermined`?**

*Honestly, our review was inconclusive. I figured I'd put `undetermined` in `policy_categories` and let Anthropic sort it out.*

That request fails. The Safety Cases API (beta) returns a 400 error when `policy_categories` contains `undetermined`, and it does the same for `benign`. A response has to commit to a case-wide `determination` of `violation` or `no_violation`. With `violation`, list one to four categories that you confirmed, such as `cyber`, or use `other` if none fits. With `no_violation`, drop `policy_categories` or send an empty list. You have 7 calendar days from the Safety Case's `created_at` to respond, and a response closes the case for good, so use the remaining time to reach a finding.